Ruth runs cloud operations for a retailer. Her team works with a cluster, provisions infrastructure from code and runs build pipelines, and she wants to see how one Claude Code plugin could connect to all three.

The plugin-structure skill in Anthropic's plugin-dev plugin (claude-plugins-official repository) sketches this in its advanced example, a made-up plugin named `enterprise-devops`. That plugin bundles three custom MCP servers, each a separate program in its own directory and each covering one area. The Kubernetes server handles cluster operations, the Terraform server handles infrastructure provisioning, and the GitHub Actions server handles CI/CD automation. The code lives under `servers/`, with a `.mcp.json` file at the plugin root:

```
.mcp.json
servers/
├── kubernetes-mcp/
├── terraform-mcp/
└── github-actions-mcp/
```

The example ties the separation to performance, listing "Separate MCP servers for parallel operations" among its scaling considerations.